The unified HIPAA configuration on Claude Enterprise plans leaves several things untouched when an organization arrives from the Claude Code and Cowork (local mode) configuration. Cowork (local mode), the Code tab in Claude Desktop, code execution, Skills, and Claude in Chrome stay as they were set. The move doesn't itself delete local work, although the cleanup that already runs on members' computers continues. Four features become newly covered: unified Claude (chat and Cowork combined in one experience), cloud sessions, cloud scheduled tasks, and Remote Control. All four start off until an Owner turns them on.